**Provider-agnostic design of the Claude Code base action**

The Claude Code base action, found in the `base-action` directory of anthropics/claude-code-action, has a provider-agnostic design, meaning it is not tied to a single provider. It supports three: the Anthropic API, AWS Bedrock and Google Vertex AI. The action's CLAUDE.md lists this among its key design patterns and marks the Anthropic API as the default of the three.